An equity research associate must summarize a conglomerate on one slide before comparing it with rivals, and its divisions perform very differently.

Step 3 of the competitive-analysis skill in Anthropic's anthropics/financial-services repository profiles the target company in a table of revenue, growth, gross margin, profitability, customers, retention and market share. A multi-segment company adds a breakdown by segment with revenue, year-over-year (YoY) revenue change, revenue share, EBITDA, EBITDA YoY and margin, and notes corporate costs if applicable. The skill's sample breakdown uses placeholder segments:

```
| Segment | Revenue | Rev YoY | Rev % | EBITDA | EBITDA YoY | Margin |
|---|---|---|---|---|---|---|
| Seg A | $25.1B | +26% | 57% | $6.5B | +31% | 26% |
| Seg B | $13.8B | +31% | 31% | $2.5B | +64% | 18% |
| Seg C | $5.1B | -2% | 12% | -$74M | -16% | -1% |
| Total | $44.0B | +18% | 100% | $6.5B* | - | 15% |
```

The asterisk on total EBITDA leads to the corporate costs note.